`default_config: {permission_policy: {type: "auto"}}` makes `auto` the default permission policy of the built-in toolset, `agent_toolset_20260401`, in Claude Managed Agents. The `configs` list in the same entry switches off `web_fetch` and `web_search`. In this Ruby SDK example an MCP toolset for the `github` server sits alongside it in `tools:`.

```ruby
agent = client.beta.agents.create(
  name: "GitHub Assistant",
  model: :"claude-opus-5-6",
  mcp_servers: [
    {type: "url", name: "github", url: "https://api.githubcopilot.com/mcp/"}
  ],
  tools: [
    {
      type: "agent_toolset_20260401",
      default_config: {permission_policy: {type: "auto"}},
      configs: [
        {name: "web_fetch", enabled: false},
        {name: "web_search", enabled: false}
      ]
    },
    {type: "mcp_toolset", mcp_server_name: "github"}
  ]
)
```